**A 400 error from two MCP beta headers**

When a Messages API request to the Model Context Protocol (MCP) connector, a beta feature, comes back with a 400 error, check how many connector versions the `anthropic-beta` header names. A value like this one triggers the error:

```
anthropic-beta: mcp-client-2026-11-21,mcp-client-2025-11-20
```

The fix is to keep one name that starts with `mcp-client` and remove the other. The API rejects any request where a second such header accompanies `mcp-client-2026-11-21`.